**Automatic or on demand: two compaction styles**

Who decides when a conversation is summarized, a token count or your program? The tool runners in the Claude TypeScript and Ruby SDKs support either answer. For a token count, configure a trigger of no less than 50,000 tokens on the `compact_20260112` edit, which needs the `compact-2026-01-12` beta. For your program's own timing, call a method on the runner object: `compact_before_next_turn` in Ruby, `compactBeforeNextTurn()` in TypeScript.